The `bedrock-runtime` endpoint on Amazon Bedrock carries Claude Haiku 4.5 alongside the model's other platforms, which include the Claude API and Microsoft Foundry. Two APIs live on this endpoint, InvokeModel and Converse, and a developer can call Claude Haiku 4.5 through either one. Model IDs there follow the Bedrock style, so the string differs from the Claude API's `claude-haiku-4-5-20251001`. Claude Haiku 4.5 is a legacy model that remains active, and Claude Haiku 5.5 is the current Haiku model to consider migrating to.